**Type annotations for messages and tool results in Python**

A manual Claude tool loop builds several lists of dicts for the Messages API, and each list can carry a type annotation. The Claude Cookbook's zoom tool notebook annotates its prompt content, its message history, its tool results and the output of one zoom call like this:

```python
content: list[ContentBlockParam]
messages: list[MessageParam]
tool_results: list[ToolResultBlockParam]
result: list[TextBlockParam | ImageBlockParam]
```

All five names used here (`ContentBlockParam`, `ImageBlockParam`, `MessageParam`, `TextBlockParam` and `ToolResultBlockParam`) come from the Anthropic Python SDK module `anthropic.types`.